The Android native lifecycle for the Zoom Contact Center SDK has four confirmed steps in the samples validation reference of the Zoom plugin for Claude, a partner-built plugin in anthropics/knowledge-work-plugins. Initialization happens in `Application.onCreate`. The service's `init` is called with a `ZoomCCItem`. The channel is presented with `fetchUI`. On cleanup, the app calls both `logoff` and `releaseZoomCCService`.